**Reference list: developer credentials that the srt Windows profile grant protects**

On Windows (alpha), Anthropic Sandbox Runtime (`srt`) can grant sandboxed commands read access to parts of the user's profile. The developer-tool locations below are protected paths, meaning that the grant never covers them and denies them to the sandbox group. Paths are relative to the profile unless a variable is shown.

- **Cloud, deployment and key directories.** These are `.ssh`, `.gnupg`, `.aws`, `.azure`, `.kube`, `.docker`, `.terraform.d`, `.wrangler`, `.vercel`, `.netlify` and `.claude`, plus `gcloud`, `gh` and `configstore` under `.config`.
- **Windows locations of the same tools.** Under `%APPDATA%` the list has `gcloud`, `GitHub CLI`, `gnupg`, `com.vercel.cli`, `netlify`, `xdg.config`, `terraform.d` and `terraform.rc`. It also has `%LOCALAPPDATA%\heroku`.
- **Tokens of further tools.** Examples are `%LOCALAPPDATA%\github-copilot`, `.config\github-copilot`, `.config\doctl`, `%APPDATA%\doctl`, `.gem\credentials`, `.pgpass`, `%APPDATA%\Composer\auth.json`, `.composer\auth.json`, `.databrickscfg`, `.boto`, `.s3cfg`, `.kaggle`, `.oci`, `.railway` and `.supabase`.
- **Individual credential files.** The grant denies `.git-credentials`, `.netrc`, `_netrc`, `.pypirc`, `.vault-token`, `.terraformrc`, `.cargo\credentials`, `.cargo\credentials.toml`, `.config\git\credentials`, `.gradle\enterprise\keys.properties` and `.gradle\develocity\keys.properties`.
- **Feed sign-in caches.** There are two, `%LOCALAPPDATA%\.IdentityService` and `%LOCALAPPDATA%\MicrosoftCredentialProvider`.

Some entries name a file and not the directory around it. A tool that installs itself beside its token file has only that file excluded. Pulumi and Fly work this way, so their entries are `.pulumi\credentials.json` and `.fly\config.yml`.